If `transcript_page_read_limit_exceeded` comes back from an oldest-first call to `GET /v1/compliance/apps/sessions/local/{session_id}/messages`, the Claude Compliance API's transcript endpoint for sessions on users' machines, do not retry it. Four steps follow instead:

1. Keep the pages already read.
2. Record the session as incomplete.
3. Continue with the rest of the export.
4. Contact your Anthropic representative and include the `request-id` response header from the failed call.

The code appears in `error.details.error_code` of a 400 `invalid_request_error`.